An engineer comparing AI models has a specific fear: a model that writes a good snippet but loses the thread over a long build, or fumbles when it must invoke an outside tool. Spring.new, a platform that turns business users' natural language prompts into custom applications, looked at this when it evaluated multiple AI models. Anthropic's customer story reports that Claude consistently delivered functional code for complex, multi-step development tasks and also executed tool calls accurately. CEO Amitay Gilboa said, "With Claude it was about the alignment of the model to the user input and the stability we have with building code and executing tool calls." Reliable code generation and tool execution became one of three reasons Spring.new chose Claude on Google Cloud's Vertex AI.